**`organization_uuid`**

`organization_uuid` appears on Activity Feed, chat, project, and session records in the Claude Compliance API. It holds the same value as `uuid` from List organizations, so the two fields join directly. Activity Feed, chat, and project records also carry `organization_id`, which identifies the same organization in `org_`-prefixed form. On chat and project records `organization_id` is deprecated, and `organization_uuid` is the field to use.